Two regional accounting firms compete for the same clients, and both use Claude with their work email. Fatima, the IT lead at one of them, asks what keeps her staff's requests separate from the rival's when both go through one hosted service.

The Microsoft 365 connector for Claude is an Anthropic-hosted integration that uses a common-scoped multi-tenant configuration. A tenant is an organization's own directory in Microsoft Entra, and everyone connecting a work or school account must authenticate with an account tied to one, on every Claude plan.

Tenants are cryptographically separated from each other. The isolation is enforced through digitally signed access tokens that bind each user to their organization's tenant. A token for one of Fatima's accountants is bound to her firm's tenant, and delegated permissions further limit that accountant to Microsoft 365 data they can already access.